**Q: Which models work with async tools in Claude Managed Agents? Same list everywhere?**

Async tools, the beta feature that lets an agent continue while its tool calls run, support these models on the Claude API and on Claude Models on Google Cloud (Anthropic managed):

- `claude-fable-5-2`, `claude-fable-5-1`, `claude-fable-5`
- `claude-mythos-5-2`, `claude-mythos-5-1`, `claude-mythos-5`
- `claude-opus-5-6`, `claude-opus-5-5`, `claude-opus-5`, `claude-opus-4-8`
- `claude-sonnet-5-6`, `claude-sonnet-5-5`, `claude-sonnet-5`
- `claude-haiku-5-5`

The list is shorter on Claude Platform on AWS. It includes every model above except the three Claude Mythos models: Claude Mythos 5.2, Claude Mythos 5.1 and Claude Mythos 5. If you run on AWS, pick one of the listed Fable, Opus, Sonnet or Haiku models.